The Activity Feed, when polled on a schedule through the Compliance API, needs a rate budget computed in aggregate. Add up the requests from all keys, linked organizations and concurrent workers, and keep that total below the shared limit of 600 requests per minute for each parent organization. Watch the `anthropic-ratelimit-requests-remaining` response header, which gives the budget left in the current window, and slow down before the limit is reached.